Trying to stop an agent from fetching a single section of a site, say `example.net/forum`, runs into a limit in Claude Managed Agents (Beta, header `managed-agents-2026-04-01`): that entry carries a path, so it is not allowed. The same holds for an entry meant to permit just one section. This rule separates Managed Agents from the Messages API, and it governs the domains placed in `blocked_domains` or `allowed_domains` on the agent toolset's `web_fetch` entry.